A florist's ordering assistant on `claude-opus-5-6` has the code execution tool switched on, yet Claude keeps checking stem availability one flower at a time instead of inside a script. The availability tool's definition has only a name, description and schema.

On the Claude API, the `allowed_callers` field of a tool definition says where a tool should be called from. Leaving it out equals `["direct"]`, which guides Claude to call the tool in the traditional way. That explains the one-by-one checks. To use programmatic tool calling, keep a `code_execution_20260120` or later tool in the request and add this line to the availability tool:

```json
"allowed_callers": ["code_execution_20260120"]
```

That value guides Claude to call the tool only from code running in the container. Either setting is strong guidance and not a hard API-level block, so the florist's backend should still handle a direct call to the availability tool.